**Can I pick an EU region for a Claude API external key?**

No. The Create External Key endpoint, `POST /v1/organizations/external_keys`, has an optional body parameter called `geo` that sets the data residency geo, and `us` is the only supported value. The geo selects the region in which the key is used, and it comes back in the `geo` field of the returned `ExternalKey` object.

```json
{
  "provider_config": {
    "type": "aws",
    "kms_arn": "arn:aws:kms:us-east-1:111122223333:key/abcd1234-5678-90ab-cdef-000011112222"
  },
  "geo": "us"
}
```

The top-level `geo` is a separate parameter from the optional `region` field inside an AWS `provider_config`, which names the AWS region.